An energy-usage analytics app gives Claude a mixed toolbox: Anthropic's `code_execution` for crunching meter data, an `mcp_toolset` connection, `web_search`, and the app's own `save_dashboard` function. The developer plans a single "fast arguments" toggle that stamps the same property onto every entry in the tools list.

The property in question, `eager_input_streaming`, belongs only on user-defined tools in the Claude API. On those, it lets input stream as it is generated instead of being buffered and validated. Server tools such as `web_search`, `code_execution` and `mcp_toolset` are different: the field is not valid on them.

The toggle should therefore add `"eager_input_streaming": true` to `save_dashboard` alone and leave the three server tool entries untouched. Even for `save_dashboard`, the flag is meant for streamed requests whose client can handle invalid JSON.